**Tracing an unexpected disconnection to the app's own side**

When a link disappears and the customer received no email, three developer-side causes are worth checking. Was the app deleted? That drops every connection simultaneously. Was the approving tester removed from **Test users**? That ends the link they approved. Did the back end send an already used refresh token after more than 30 seconds had passed since it was first used? That ends the link too. Linked billing, in beta on Claude Platform, sends no customer email for any of them.